**`OTEL_RESOURCE_INCLUDE_HOST` in Claude Code**

`OTEL_RESOURCE_INCLUDE_HOST` controls whether Claude Code includes host details in its OpenTelemetry resource attributes. It is off by default. When it is on, two attributes are included:

```
host.name
host.id
```

Claude Code 2.1.326, released November 16, 2026, was the version that added `OTEL_RESOURCE_INCLUDE_HOST`.